`session.status_run_started` is the webhook event that wakes a webhook-triggered self-hosted worker in Claude Managed Agents (beta, header `managed-agents-2026-04-01`). A self-hosted worker is a process on your own infrastructure that claims session work from a queue and runs the tool calls. To use the event, define a webhook endpoint in the Claude Console that listens for it, and have your handler start the worker each time it fires. The Python, TypeScript and Go SDK workers support this pattern, but the `ant` CLI worker does not.